A florist orders stems from a wholesaler whose website has to be operated by hand, so a developer built an agent that works the screen on the shop's behalf. It ran on Claude Opus 5 over the Claude API, and pointing it at `claude-fable-5-2` produced a 400 error.

The agent relies on computer use and declares the earlier `computer_20251124` tool, which Claude Opus 5 accepts with its beta header. Claude Fable 5.2 returns a 400 error for that tool on every platform except Amazon Bedrock, and the Claude API is one of the platforms that reject it.

The repair has two parts. Declare `computer_toolset_20260801` in place of `computer_20251124`, and update the agent loop so that it works with the toolset. Changing the declaration covers only the first of those parts.